At versions 4.5, 4.6, 5 and 5.5, comparing Claude Opus with Claude Sonnet in Anthropic's detailed documentation involves two system cards, one per model. Version 5.6 needs just one link: https://www.anthropic.com/document/claude-opus-5-6-sonnet-5-6-system-card. Claude Sonnet 5.6 is covered there together with Claude Opus 5.6, in a shared document titled Claude Opus 5.6 and Sonnet 5.6 System Card, with Opus listed first.